**Q: Ugh, I just hit my Claude Pro usage limit in the middle of a project. If I upgrade to Max right now, am I still stuck waiting for the reset?**

You won't have to wait. Upgrading from Claude Pro to Claude Max starts your usage fresh on the Max limits right away. Even though you've reached your Pro limit, you can keep using Claude without waiting for your session to reset. To do it, log in to your Claude account, select "Upgrade to Max," choose the 5x or 20x usage tier and confirm the upgrade. The plan change is immediate, and so is the fresh start on usage.